Kofi, a product analyst at a gym chain, has to pitch a system that sends member requests to the right department. He wants a worked example of which figures such a pitch should report.

An evaluation answer in the Claude Cookbook guide "Retrieval augmented generation" (July 2, 2024) cited a Claude classification example, also described as request routing, measured on three metrics:

- 89.01% accuracy
- 1.61 seconds 95th percentile response time, the time within which 95 percent of responses arrive
- $0.0004 average cost per request

The three figures cover correctness, speed and spending. They were results from that one example as cited in July 2024, so they don't predict what the gym's requests will produce. Kofi can borrow the layout and fill it with measurements from his own Claude classifier.